**Setting `ANTHROPIC_AUTH_TOKEN` and clearing `ANTHROPIC_API_KEY`**

`ANTHROPIC_AUTH_TOKEN` holds the `org:admin` access token that the Anthropic SDKs send on Admin API requests for customer-owned storage, part of the Enterprise Frontier Safeguards beta. It loses to `ANTHROPIC_API_KEY`: with both variables present, the SDK authenticates with the API key. Prepare the shell like this before running the setup program, replacing the placeholder with your token:

```bash
export ANTHROPIC_AUTH_TOKEN="<org:admin access token>"
unset ANTHROPIC_API_KEY
```